**A filter nobody can tap**

Volunteers at a food bank use a shift-signup app in Claude on their phones. The "Filter by day" button at the top edge does nothing, however hard they press.

The signup tool is an MCP App, an interactive interface within Claude's conversation, and its button sits under Claude's mobile navigation bar. Users can't interact with anything rendered outside the safe area.

The developer should render the interactive portion of the app inside that area. Doing so keeps the mobile navigation bar and the chat input from obscuring controls, and it respects the chat screen's content margins. The host supplies the boundaries as pixel values in `hostContext.safeAreaInsets.{top, right, bottom, left}`. Applying them as padding on the root container moves the filter button to where volunteers can reach it.